**Q: I'm new to the Claude API's beta organization endpoints and want to check my understanding. To add someone to a workspace, do I use the same URL that lists the members, just with a different HTTP method?**

Yes, that's correct. Create Workspace Member shares its path with List Workspace Members, and the method tells them apart. Creating a member uses POST, while listing uses GET:

```
POST /v1/organizations/workspaces/{workspace_id}/members   (Create Workspace Member)
GET  /v1/organizations/workspaces/{workspace_id}/members   (List Workspace Members)
```

Only `{workspace_id}` appears in the create path. A POST whose path also ends in `/{user_id}` is a separate beta endpoint, Update Workspace Member.